**Q: How do I see which connectors are blocked in our Claude Enterprise org, and then lift one of those blocks, by API?**

Use the Connectors API, which is in beta, with two scopes on an Enterprise Admin API key. Viewing blocks takes `read:connectors`, which also shows your organization's connectors, what each custom role allows on them, and members' connector requests.

Lifting the block takes `write:connector_requests`. The name mentions only requests, but the scope sets and removes blocks in addition to approving and denying connector requests. Since it doesn't cover the read endpoints, your look-then-remove flow needs both scopes on the key.